The expected-CA list in a Claude Enterprise MCP tunnel leak check begins with printed fingerprints. The engineer prints the certificate authority (CA) fingerprint for each install of the tunnel, with no exceptions for installs that are stopped or that sit on the same cluster or host as another install. A host that was added to an install has no separate CA, since it uses the CA of its first host.